A payroll-calculator startup has an agent that can run its tax scripts but cannot fix them. Whenever a script fails, an engineer copies the suggested patch into the file, saves it and asks the agent to try again.

Two Anthropic-provided tools on the Claude API split this work. The text editor tool views and modifies text files to debug, fix and improve code. The bash tool lets Claude request shell commands that the application runs in a persistent session. They pair well: Claude edits the file with the text editor tool, then requests the command that runs it with the bash tool.

The bash half is declared in the Python `tools` list as `{"type": "bash_20250124", "name": "bash"}`. Claude does not execute the command itself. The application runs it and returns the output in a `tool_result`, setting `is_error` to `true` when the command fails.